`client.messages.batches` is the Claude Ruby SDK resource for Message Batches, and three of its methods make up the normal workflow. `create` submits the requests, `retrieve` exposes `processing_status` so the program can wait for the Symbol `:ended`, and `results_streaming` supplies the result entries afterward.

```ruby
batch = client.messages.batches.create(requests: requests)

sleep 60 until client.messages.batches.retrieve(batch.id).processing_status == :ended

client.messages.batches.results_streaming(batch.id).each do |entry|
  puts "[#{entry.custom_id}] #{entry.result.type}"
end
```

In this example, `requests` is an array of hashes, each with a `custom_id` and a `params` hash.